**I'm copying the Claude Cookbook's latency experiments and want to try less thinking. Do I use the same "off" value for Haiku 5.5 and Sonnet 5.5?**

No, the latency optimization notebook uses a different alternative for each of those two models. Thinking is controlled by the `type` field of the Claude API's `thinking` request parameter. The baseline type is `"adaptive"`. For Claude Haiku 5.5 the alternative is `"disabled"`, which turns thinking off, and for Claude Sonnet 5.5 it is `"between_tools"`. As Python request arguments:

```python
haiku = {"model": "claude-haiku-5-5", "thinking": {"type": "disabled"}}
sonnet = {"model": "claude-sonnet-5-5", "thinking": {"type": "between_tools"}}
```

When you reproduce the comparison, keep each type paired with its own model as shown, and measure it against the adaptive baseline.